Mei starts a remote Claude Code task and tries to install her team's plugins inside it. The collection lives on the company's self-hosted GitHub, and the install fails even though it worked on her laptop that morning.

Cloud sessions are not reliable for plugin marketplaces hosted on GitHub Enterprise Server (GHES). A cloud session clones marketplaces inside its sandbox, and that sandbox can reach a GHES instance only when the session's repository is on that same instance. A different host is unreachable. Its git credentials are also scoped to the session's repositories, so an install can fail even when the marketplace and the repository share an instance. Mei should add the marketplace through the Claude Code CLI, managed settings, or claude.ai instead. GHES support applies to Team and Enterprise plans.